Tom runs a small design studio and is building a tool that displays his team's Zoom to-do items and clears out finished ones. He wonders whether one permission handles both jobs.

In Zoom's classic OAuth scopes (named permissions granted to an app), reading and deleting tasks are listed separately. The Zoom plugin in Anthropic's knowledge-work-plugins repository sets them out in `classic-scopes.md` under the Tasks category. `tasks:read` gets a user's tasks and `tasks:read:admin` gets an account's tasks, and both cover "List tasks" and "Get task details". The "Delete a task" API belongs to its own pair: `tasks:delete` for a user's tasks and `tasks:delete:admin` for an account's tasks. Tom's tool therefore needs one scope from each pair, such as `tasks:read:admin` with `tasks:delete:admin` for tasks across the account.